**Briefing for lawyers who review policy-monitor drafts**

The policy-monitor skill of the AI Governance plugin (`ai-governance-legal`) hands reviewers drafts, not finished changes. It edits neither the AI policy nor the use case registry, the list of AI use cases and their status. Claude drafts suggested language, flags decisions and registry gaps, and drafts registry entries; a human reviews and approves every change.

One kind of draft is a registry row. In direct query mode, where a user describes a proposed AI practice, a use case missing from the registry gets a row giving the use case, Approved or Conditional, and the conditions. It is meant for the Use case registry in `~/.claude/plugins/config/claude-for-legal/ai-governance-legal/CLAUDE.md`.

Policy text is the other kind. Claude is instructed to read the actual policy and write in its voice and style, and each suggestion should name the section that it belongs in. Where no suitable section exists, expect a proposal for a new one with its header drafted. Disclosure language should be readable by the affected employee or customer as well as legally accurate.

The wording will tend toward general terms on purpose. In the skill's view, the field moves fast and vague language ages better than specific commitments, which makes AI policy language unusually prone to going out of date. It therefore favors "AI-assisted" over names of models that will change, and "automated or AI-assisted decisions" over technical descriptions.

Reviewers should not treat a policy-monitor report as a regulatory check. The skill watches drift in internal practice, and catching incoming regulations is the job of the `reg-gap-analysis` skill.